**Q: Our MCP SDK repo has its own labeling habits. Why does it matter which issue labels we use, or when we apply them?**

Model Context Protocol (MCP) SDK repositories must use the standard issue triage labels, and two tier metrics are computed from them. Triage response time runs from issue creation to the first label. Critical bug resolution time runs from the `P0` label, which marks a critical issue, to the issue's close. Those figures correspond to tier deadlines: Tier 1 triages within 2 business days and resolves critical bugs within 7 days, while Tier 2 has a month and two weeks respectively.